Teams at a multinational manufacturer reach Sonnet 4.6 in different ways: some through Amazon Bedrock, others through Google Cloud's Agent Platform or Microsoft Foundry. The administrator has started copying the same contracted prices into Claude Code once per ID variant, dated snapshots included.

One row is enough. In the managed `modelPricing` setting (Claude Code v2.1.242 or later), a row under `overrides` that is keyed by a built-in model's ID applies to every dated snapshot ID and provider-specific ID of that model. The key can be the model's own ID, such as `claude-sonnet-4-6`, or the Bedrock, Agent Platform or Foundry ID that Claude Code itself uses for it:

```json
{
  "modelPricing": {
    "overrides": {
      "claude-sonnet-4-6": {
        "input": 2.4,
        "output": 12,
        "cacheRead": 0.24,
        "cacheWrite": 3
      }
    }
  }
}
```

A model ID that matches another key exactly uses that key's row instead.